**Glossary of streaming terms: Claude API, Anthropic Python SDK**

**Content type.** The kind of material in a streamed Claude response. There are three: text, thinking blocks and tool use. Code that treats them differently iterates with `for event in stream:` inside a `client.messages.stream(...)` block.

**`event.type`.** The field that such a loop branches on. Two values do the work for text and thinking: `"content_block_start"` and `"content_block_delta"`.

**`content_block_start`.** The event that opens a block. Its `event.content_block.type` tells which kind is beginning: `"thinking"` for a thinking block, `"text"` for a text block.

**`content_block_delta`.** An event that carries content of a block. The value of `event.delta.type` determines which attribute holds that content.

**`thinking_delta`.** The delta type for thinking content. The string is in `event.delta.thinking`.

**`text_delta`.** The delta type for response text. The string is in `event.delta.text`.

**`text_stream`.** An iterator on the object returned by `messages.stream()` that yields Claude's text in pieces. The statement keywords depend on the client:

```python
# synchronous
with client.messages.stream(
    model="claude-opus-5-6",
    max_tokens=64000,
    messages=[{"role": "user", "content": "Describe a lighthouse"}]
) as stream:
    for text in stream.text_stream:
        print(text, end="", flush=True)
```

With an async client, the two lines become `async with async_client.messages.stream(...) as stream:` and `async for text in stream.text_stream:`. The `print(text, end="", flush=True)` call stays the same and puts each piece on screen as it arrives.

**`get_final_message()`.** A method on the same helper stream that returns the accumulated message.

**Raw event iterator.** What `messages.create(stream=True)` returns. Neither `text_stream` nor `get_final_message()` comes with it, since both belong to the `messages.stream()` helper.